**Where a Claude Code plugin keeps files across updates**

Caches, virtual environments and installed `node_modules` need a home that remains after a new plugin version arrives. Claude Code provides one per plugin at `~/.claude/plugins/data/<id>/`, with `<id>` built from the plugin's identifier. The author doesn't have to make the folder, since it comes into existence on first reference. Hooks, server configurations and other components address it by the variable `${CLAUDE_PLUGIN_DATA}`.

```bash
cd "${CLAUDE_PLUGIN_DATA}"
```